# How to prepare SSH hosts for Claude Desktop v18.57950

Code sessions in Claude Desktop can run on SSH hosts, and each desktop release expects particular software there. These steps are for administrators who install Claude Code and the SSH helper on hosts themselves or serve them from their own mirror.

**1. Stage the files for v18.57950.1 (2026-12-08).** This release needed two things on the host: Claude Code 2.1.337 and the SSH helper version that begins with b64ef881a84f. Both had to be added before computers updated. Until then, updated computers might not start or reach SSH sessions there. Version 18.57950.0, which some computers got first, used the same pair.

**2. Add one more Claude Code version for v18.57950.2 (2026-12-09).** The next day's release moved the requirement to Claude Code 2.1.341 and kept the helper at b64ef881a84fdc08c3d2de36e2d39269e388a0bd. Without 2.1.341 in place first, sessions on the host might not start.

**3. Check the hooks on Linux hosts.** In third-party (3P) deployments, v18.57950.1 added support for `WorktreeCreate` hooks on Linux SSH hosts. With Worktree on, a new session works in the hook's folder. Support was on for Bedrock, Vertex AI, Foundry and most gateways without the Admin Console, so an existing hook could take effect after the update. Adding `EnterWorktree` to `disabledBuiltinTools` turns it off.

**4. Decide about Code Mode.** The same 3P release brought Code Mode (experimental) to Linux and Mac SSH hosts, and to local Code sessions, on Bedrock, Vertex AI or Foundry. People turn it on in `settings.json`. Installs configured by a device profile or a server did not get it in that version. Elsewhere, add `REPL` to `disabledBuiltinTools` to keep it off.